**What exactly comes back if I send a thinking-off request to Claude Sonnet 5.6? I want to recognize it in our logs.**

You get a 400 `invalid_request_error`, and the message names the type you sent. Code written for Claude Sonnet 5, 4.6, 4.5 or 4, or for Claude Haiku 5.5 or 4.5, turns thinking off with `thinking={"type": "disabled"}` and sees:

```text
"thinking.type.disabled" is not supported for this model. Use "thinking.type.adaptive" and to minimize thinking, set "output_config.effort" to "low".
```

Claude Sonnet 5.5 code uses `thinking={"type": "between_tools"}` instead, and sees:

```text
"thinking.type.between_tools" is not supported for this model. Use "thinking.type.adaptive" and to minimize thinking, set "output_config.effort" to "low".
```

The fix is identical for both. Switch to adaptive thinking, where the model decides when and how much to think, and set effort to `low`.